Diego lets an agent refactor a large codebase with prompts switched off, but he keeps hand-tuned files under `/golden` that it shouldn't edit. He has been copying the folder away before each run.

In the Claude Agent SDK's `bypassPermissions` mode, he can use a deny rule. Deny rules, `ask` rules that apply, and hooks are evaluated before the permission mode step, so they can still block a tool. Diego adds this rule to `disallowed_tools` in his Python options, where `//` marks an absolute path:

```
Edit(//golden/**)
```

Claude Code then blocks Claude's file tools from writing there. A script that Claude runs and that opens files itself can still write to the folder. The cross-session messaging safeguards also continue to apply in this mode. Claude otherwise has full system access, so the environment should be a controlled one.